**Questions and answers on configuring a Cowork plugin**

The answers below follow the create-cowork-plugin skill in Anthropic's knowledge-work-plugins repository.

**How does a token reach a remote MCP server?** An HTTP server entry in `.mcp.json` can set `headers`, and every MCP config supports `${VAR_NAME}` substitution from the user's environment variables:

```json
{
  "mcpServers": {
    "api-service": {
      "type": "http",
      "url": "https://api.example.com/mcp",
      "headers": {
        "Authorization": "Bearer ${API_TOKEN}"
      }
    }
  }
}
```

A required variable such as `API_TOKEN` should be documented in the plugin README.

**What do the other server entries look like?** The SSE example pairs `"type": "sse"` with the Asana URL `https://mcp.asana.com/sse`. The stdio example uses `command`, `args` and `env`, running `node` on `${CLAUDE_PLUGIN_ROOT}/servers/server.js`. That variable expands to the plugin directory and should always be used for portability.

**What does a command hook send back?** It writes JSON to stdout, for instance `{"decision": "block", "reason": "File write violates naming convention"}`. Besides `block`, the decision can be `approve`, or `ask_user` to ask for confirmation.

**How is a legacy command limited to certain tools?** Its `allowed-tools` frontmatter field does this. `Read, Write, Edit, Bash(git:*)` lists specific tools, `Bash(npm:*), Read` confines Bash to specific commands, and `["mcp__plugin_name_server__tool_name"]` names an MCP tool in an array.

**Why does a skill say `~~chat` instead of a product name?** Skills and agents use `~~category` placeholders for whichever tool the user connects, so `~~project tracker` could be Linear, Jira or Asana. Customization with the cowork-plugin-customizer skill replaces each placeholder with a specific tool name.